Since last week, a marketing consultant named Omar has been dropping five or six requests at a time into one Claude conversation and letting them run side by side. He notices his plan's usage going down more quickly than when he worked through one chat at a time, and suspects something is wrong with his account.

Omar is using the new version of Claude projects (beta), where Claude breaks a project's work into parallel threads that run in the cloud. What he sees is expected. Projects draw from the plan's usage like any other use of Claude, and running several threads at once uses it faster.

So the same allowance that covers his ordinary chats also covers his project threads. When he wants his usage to last longer, he can have fewer threads running at the same time.